The slot a response occupies should not decide a head-to-head comparison. When a grading model weighs two outputs from a Claude API application, the eval can either assign A and B at random for each case or have both orderings graded and take their average. Either method addresses position bias, a known weakness of pairwise grading by an LLM judge.